Claude Haiku, described in Anthropic's Zapia case study as the smallest and fastest model in the Claude family, handled most of the traffic for BrainLogic's AI assistant Zapia. The aim was quick responses with controlled costs. BrainLogic CTO Nicolás Loeff said, "The smaller models like Haiku handle almost 99% of the traffic." He added, "We spend a lot of energy trying to handle as much traffic as possible in each layer to control costs." The case study gives no Haiku version number.